**`!scheduled` in Claude Tag**

```text
@Claude !scheduled
```

Run in a Slack channel, this Claude Tag command makes Claude reply in the thread with the channel's routines. Routines are the standing work Claude runs there: scheduled jobs, watched channels, and similar ongoing tasks. The list is limited to that one channel's routines. The command was earlier named `!routines`, and that name behaves in the same way.